An MCP tool's image output does not stay an image on a Claude deployment hosted on Azure in Microsoft Foundry. The deployment puts text in the image's place, and the request raises no error. That sets this restriction apart from other Azure hosting limits such as code execution or the Files API, where an unsupported request is refused with `400 Bad Request`. Here the absence of an error does not show that the image was kept.